**Q: We've been reading about Claude Managed Agents and my teammate insists the sandbox always has to be hosted for us. Can we host it ourselves?**

You can. Claude Managed Agents supports self-hosted sandboxes, so your teammate's belief doesn't hold. The configuration that selects this option sets the config type to `self_hosted`, written in shorthand as:

```
config:{type:self_hosted}
```

The setup also involves `ANTHROPIC_ENVIRONMENT_KEY`, so expect to deal with that name when you prepare your side. Before you commit, consider the security split too: with a self-hosted sandbox, the customer owns hardening, egress, key custody and trust boundaries. The setup details are at `https://platform.claude.com/docs/en/managed-agents/self-hosted-sandboxes.md`.